**Q: After I move my Claude Desktop data with the zip file, the two computers stay linked, don't they? And is the old one emptied out?**

Neither happens. On Claude for Government, moving Claude Desktop data by exporting a zip file and importing it elsewhere is a copy, not a sync, so the computers aren't kept matched afterward. Your data also remains on the old computer, and you should keep that computer until you've finished the move. Once the zip file has served its purpose, delete every copy, because it isn't encrypted. The move is available when your organization allows it and both computers run Claude Desktop 6.6395.0 or later on the same operating system, signed in to the same tenant (your agency's deployment).